**Where should a Claude Managed Agent's tools run?**

For simple jobs, Anthropic's sandboxed container is enough, and that is the `cloud` environment type in Claude Managed Agents. The answer changes if the work needs a binary or dataset missing from that container, if secrets have to remain on your infrastructure, or if tool execution itself must happen there. Those cases call for running the tools on your own worker, an arrangement configured as a `self_hosted` environment.